**Pointing Claude Code at a specific GitHub pull request**

To have Claude work on one particular GitHub pull request, identify it when you type the command. If you want a watch, meaning Claude's ongoing handling of failing checks, conflicts, and comments, make sure that the pull request is yours and that you've checked out its branch. Then give its URL or its number as the argument to either `/ship` or `/steward`, as in `/ship 41`.